**Supporting customers on mixed versions**

Ingrid ships a desktop client on the TypeScript Agent SDK, and some installs run an older Claude Code. Her matching code reads only `user_message_uuids`, the list of sent messages a turn answered, so those installs never pair a reply with its message.

The list requires Agent SDK v0.3.259 or later. A first reply or result that carries `user_message_uuid`, the single echoed `uuid`, without the list came from an earlier Claude Code version, and the application should fall back to the single field:

```typescript
function answers(
  frame: { user_message_uuid?: string; user_message_uuids?: string[] },
  sentUuid: string,
): boolean {
  if (frame.user_message_uuids) {
    return frame.user_message_uuids.includes(sentUuid);
  }
  return frame.user_message_uuid === sentUuid;
}
```

The fallback has a limit: when Claude Code merges several messages into one turn, the single field names only the last of them.